**What do the planning tools in Claude's Adobe Workfront plugin cover?**

They deal with workspaces. The Claude marketplace listing for the Adobe Workfront plugin shows four tools with the `planning_` prefix, and each has "workspace" in its name:

- `planning_get_workspace`
- `planning_get_workspace_list`
- `planning_create_workspace`
- `planning_create_workspace_from_template`

Two of them retrieve information: the first gets a workspace and the second gets a list of workspaces. The other two create workspaces, with `planning_create_workspace_from_template` named for starting from a template. These four are the only `planning_` tools on the listing, and the remaining 20 of the plugin's 24 tools begin with `approvals_`.